Two symptoms appeared together for Hana, who maintains a research assistant agent at a university lab: the agent could no longer save new notes, and new sessions could not be connected to its usual store. Removing an outdated note still worked, which puzzled her.

That pattern matches an archived agent memory store. Archived stores reject new memory writes and cannot be attached to new sessions, while deletion and redaction remain permitted for privacy scrubbing. Redaction scrubs the stored content of a specific version while preserving the version's existence in the history.

The Claude Compliance API activity feed records archiving as `platform_memory_store_archived`, a `PlatformMemoryStoreArchived` object:

```
GET /v1/compliance/activities?activity_types[]=platform_memory_store_archived
```

Hana looks for her store's ID, such as `"memstore_01HX..."`, in the `memory_store_id` field of the results.